Before a legacy codebase is analyzed or modernized with Claude Code, someone has to confirm that the environment is ready, note where the code is located, and list what needs fixing. In the code-modernization plugin from the anthropics/claude-plugins-official repository, that job belongs to the first command to run, `modernize-preflight`. A user supplies a system name, optionally a target stack, and optionally a source directory, in the form `<system> [target-stack] [--source <path>]`. A value beginning with `--` in the target-stack position is read as a flag, so it is never mistaken for a technology name.